After her team's first automation project goes live, a head of growth at a travel startup has to write the retrospective. The hours saved are easy to report, but she suspects the project produced something else worth recording.

Anthropic's article "Building AI agents for startups" (November 3, 2025) says first deployments of AI agents do more than deliver immediate wins. They teach startups what matters for their specific context, and Anthropic names three lessons: how the startup's data integrates with agents, what prompting works for its use cases, and how workflows need to adapt. In the article's words, "These insights become the playbook for scaling." Her retrospective can therefore give a part to each of the three: data integration, prompting and workflow changes.